**Invalid `browser_state` blocks**

`browser_state` reports tabs and state changes in results of the Claude API's browser use tool (`browser_toolset_20260801`). The API returns `invalid_request_error` when the block:

- sits on an `is_error: true` result, or on one not answering a browser member tool call;
- appears more than once in a result;
- has a non-empty `tabs` without exactly one `active: true` entry;
- repeats a `tab_id`;
- has a `tab_opened` whose `tab_id` isn't in `tabs`;
- has two state changes for one `download_id`;
- has a state-change field its `type` doesn't declare;
- has a field over its limits.